# What Select element sends to Claude

**Select element**, a control in Claude Code Desktop's iOS Simulator pane, lets you pick an element on the simulated device's screen and attach it to a message with **Add to chat**. When you send the message, Claude receives details of each element you added, such as a picture of it and its accessibility label and value. The control requires Claude Desktop v18.58791.0 or later, and the pane is in public beta on macOS.